Learning by running code suits the technician-turned-developer behind an HVAC troubleshooting assistant. Before touching his own Claude API integration, he wants to watch a complete cost reduction play out from start to finish.

Anthropic's cookbook "Cost optimization on the Claude API" is a runnable end-to-end worked example of the cost-optimization workflow:

```
https://platform.claude.com/cookbook/cost-optimization-cost-optimization
```

It is fetched when the full write-up is wanted. The required reading before sizing any savings is the Pricing page and the guide "Optimizing for cost and intelligence". One caution applies when he adapts the example: the cookbook's client-side prune recipes, which remove old content from a conversation, do not account for preserved thinking. Anthropic's Preserved thinking page governs which history edits are valid.